The initiating-coverage report template in Anthropic's financial-services repository is an outline for an equity research initiation report, and it is meant to be converted into a professional Word document. The conversion uses the DOC skill, which the template also calls the DOCX skill. The finished document should have proper formatting, styles, headers and footers, and page numbers, with consistent styles for headers, body text, tables and charts throughout.